**What-if analysis: five attempts that an EFS bucket stack refuses**

The Enterprise Frontier Safeguards (EFS) CloudFormation template guards a customer-held S3 bucket with role trust policies and a bucket policy. The trust cases apply to the ingest, read, maintenance, media-erasure and verify roles.

1. *A role in account `804820989669` with a different name calls `sts:AssumeRole`.* `AnthropicRolesAssumeWithExternalIdAndPurpose` needs an ARN like `arn:aws:iam::804820989669:role/anthropic-storage-broker-*`, so the call fails.

2. *A broker role sends another stack's external ID.* The statement's four conditions must hold together: broker ARN, Anthropic's `aws:PrincipalOrgID`, the stack's `sts:ExternalId`, and an accepted `sts:SourceIdentity`. One mismatch is enough to refuse.

3. *A broker role tries the media-erasure role with source identity `anthropic-efs-read`.* That role lists only `anthropic-efs-purge`. `AnthropicRolesNameTheirPurpose` allows `sts:SetSourceIdentity` for `anthropic-storage-broker-*` roles in Anthropic's organization only with values on the role's own list.

4. *A client connects without TLS.* `RequireTls` denies `s3:*` on the bucket and its objects whenever `aws:SecureTransport` is `"false"`. It is one of four denies, beside `NobodyHardDeletesSlabVersions`, `OnlyThisStacksAnthropicRoles` and `NoAnthropicRoleUnderAPath`. The fifth statement, `S3DeliversInventoryReports`, is the policy's one allow.

5. *An account administrator permanently deletes a version under `slab/`.* The deny on `s3:DeleteObjectVersion` names `Principal: "*"` and covers `slab/` and `safeguards-data/slab/`, so the administrator is refused as well. Lifecycle rules continue to remove those versions. Media is treated differently: `anthropic-efs-${RoleDigest}-media-erasure` can hard-delete versions under `media/` and `safeguards-data/media/`.